Among entries in Anthropic's changelog, one dated September 3, 2026 is tagged with the API account type, the Engineering department, and the CLI surface. It concerns describing agents, environments, skills, memory stores, and deployments in repository files and approving a printed plan. The feature those three tags describe is `ant apply`, a command added in ant CLI version 1.30.0.